An OpenTelemetry span exported by the Claude API is always subject to the API's maximum on content bytes, and you can set a lower cap per telemetry destination, down to 1 byte. Without a cap, meaning `null` or no value at creation, only the API's maximum applies. A request that goes over is answered with an error stating the maximum. The setting for this per-span cap is `traces.max_content_bytes`.

```json
{
  "endpoint_url": "https://gateway.example.com",
  "workspaces": { "type": "all" },
  "traces": { "max_content_bytes": null }
}
```